Should a Go developer describe Claude's JSON reply with a struct or with a raw JSON schema? Structured outputs in the Claude Go SDK allow either, and the answer settles the call. Choosing the struct means accepting a beta feature and sending the request through `client.Beta.Messages.New`. Choosing the raw JSON schema keeps the request on the stable `client.Messages.New`.